An MCP server tool called `read` cannot be declared under that name as a custom tool in Claude Managed Agents (beta), because `read` is already a built-in agent tool; `bash` is off limits for the same reason. When picking a replacement, avoid starting it with `mcp__` or `ant__`, which are reserved prefixes. These constraints belong to the `name` field of every custom tool, meaning a tool that the developer's code executes.